"Keep cost per task where it is, accept no loss of quality, and shorten the full task for the typical request" is one complete set of limits for speeding up a Claude application. Each part has alternatives. Cost may double or be unlimited, a quality drop may be allowed, time to first output (TTFT) may replace time to last token (TTLT), and p90 or p99 may replace p50. These four choices are the restrictions that `/claude-api latency-optimize` asks about.